A helper for Raspberry Pi hobbyists was asked whether a tutorial suits the user's board. The reply requests a web search and a shell command, yet contains no search results, and the developer suspects an outage. This is expected behavior of the Claude Messages API. Web search is a server tool, which the API runs; `run_command` is a client tool, which the app's code runs. When Claude calls both in one group of parallel tool calls, the API returns `tool_use` without running the server tool, so the client tools go first:

```json
{
  "stop_reason": "tool_use",
  "content": [
    {"type": "server_tool_use", "id": "srvtoolu_01HxbWnMRmbWyMfUtJKC45rA",
     "name": "web_search", "input": {"query": "example article"}},
    {"type": "tool_use", "id": "toolu_01PjgRJLbXrXEMZwDNYLnBqk",
     "name": "run_command", "input": {"command": "uname -a"}}
  ]
}
```

The search completes in a later response, after the command's result is sent back.